Whether the MCP server to be integrated into a Claude Code plugin is of the stdio, SSE, HTTP or WebSocket type, the same skill covers it. All four fall under the MCP server integration skill of the Plugin Developer Toolkit, listed in the claude.com plugin marketplace as plugin-dev. Asking "how do I set up an MCP server?" is one way to load that skill automatically.